**Once a credential is archived, is its variable name used up for good? And does the old secret stick around?**

No on both counts. Archiving a credential in a Claude Managed Agents (beta) vault has two effects. First, the stored secret is purged, so a replacement needs the value supplied again from wherever you keep it. Second, the credential's key is released. The key is the field that must be unique among a vault's active credentials: `secret_name` for environment-variable credentials and `mcp_server_url` for MCP credentials. After you archive a credential named `NOTION_API_KEY`, you can create another with that same `secret_name` in the same vault. Do the steps in that order, because creating the replacement while the original is still active returns a 409 for the duplicate key.